Halving what it costs to route a ticket is one example goal for a team that moves its routing to Claude. Stated precisely, the target is an average 50 percent drop across 100 tests, with the team's current routing method as the baseline. A companion goal concerns correctness: the predicted intent matches the actual intent 95 percent of the time out of 100 tests. These two illustrative targets are the cost per classification threshold and the accuracy threshold of a ticket-routing evaluation.